International Committee of Medical Journal Editors (ICMJE) style is the preferred way to cite literature in protocols written from the clinical trial protocol template in Anthropic's anthropics/healthcare repository. Whatever format is chosen should be consistent, standard and modern, and it might follow the requirements of the journal expected to publish the work, such as JAMA or N Engl J Med. Every publication referenced in the protocol, along with relevant literature, is listed under 11 References.